**Questions before rolling out the Claude Code MDM templates**

These questions concern the example templates in `examples/mdm` of the anthropics/claude-code repository, which deploy Claude Code managed settings through mobile device management (MDM) tools or Group Policy.

*Are the templates supported and known to be correct?*
Not necessarily. The directory's README warns that they are community-maintained and may be unsupported or incorrect. Responsibility for a correct deployment configuration rests with the deployer.

*What do the templates configure as provided?*
They all encode a single minimal example, `permissions.disableBypassPermissionsMode`. More complete example configurations are in `../settings`, the directory alongside `examples/mdm`.

*Does any template contain placeholder values?*
Yes. In `macos/com.anthropic.claudecode.mobileconfig`, the `PayloadUUID` and `PayloadOrganization` values are placeholders to be replaced with the deployer's own, and the `uuidgen` command generates a UUID. That file is a full configuration profile, intended for local testing or for MDMs that take a complete profile.

*How widely should the first deployment go?*
The README recommends one machine first, before the fleet.

*What shows that the test worked?*
Claude Code's `/status` command has a list headed **Setting sources**, and the deployed settings should be named there. The README gives `Enterprise managed settings (HKLM)` as an example for Windows and `Enterprise managed settings (plist)` as an example for macOS.